Halfway through a refactor, Daniel notices that Claude Code is rewriting a payment helper his team plans to delete next week. He forgot to mention this in his prompt. His habit from other tools is to wait for the run to finish, undo everything and start over with better instructions.

Waiting is unnecessary. Claude Code works through an agentic loop of gathering context, taking action and verifying results, and the user can step in at any point in that loop. Daniel has three options. He can add context, such as telling Claude the helper is being removed. He can interrupt the work in progress. Or he can steer the model toward a different approach, for instance asking it to leave the helper alone and update only the code that calls it.